# Code review: token exchange settings for a self-hosted Claude Managed Agents gateway

This change targets a self-hosted Claude Managed Agents server with `inference.provider: gateway` and the `oauth_exchange` supplier. The server should trade a signed assertion for a short-lived token and send it to the model gateway, which expects `X-Gateway-Token: Bearer <token>`. The diff adds these blocks under `inference.credentials`:

```yaml
send_as:
  header: X-Gateway-Token
exchange:
  token_url: "https://idp.example.com/token"
  scope: "models.read,models.invoke"
  auth:
    type: client_secret_post
  headers:
    X-Team-Number: 0042
```

**Missing `grant_type`.** An exchange needs both `token_url` and `grant_type`. Add the one that the endpoint expects, such as `urn:ietf:params:oauth:grant-type:jwt-bearer`.

**Incomplete client authentication.** Both `client_secret_post` and `client_secret_basic` require `auth.secret_file`, the path of a file with the secret. The presence of `exchange.auth` also makes `client_id` mandatory.

**Scope separator.** Scopes are separated by spaces, not commas.

**Unquoted header.** Every value in `exchange.headers` must be quoted. This map and `exchange.params`, which allows up to 16 extra request parameters, exist only in the settings file.

**Scheme.** `Bearer` is the default word only under the default `Authorization` header. A custom header gets no scheme unless you set one.

Leaving `encoding` unset is fine: it defaults to `form`, with `multipart` as the alternative.

The corrected version:

```yaml
send_as:
  header: X-Gateway-Token
  scheme: Bearer
exchange:
  token_url: "https://idp.example.com/token"
  grant_type: "urn:ietf:params:oauth:grant-type:jwt-bearer"
  client_id: "cma-gateway-client"
  scope: "models.read models.invoke"
  auth:
    type: client_secret_post
    secret_file: /secrets/client-secret
  headers:
    X-Team-Number: "0042"
```